**roadmap-update (Product Management plugin)**

`roadmap-update` is a skill in the Product Management plugin, which Anthropic publishes in its GitHub repository anthropics/knowledge-work-plugins. The skill updates, creates or reprioritizes a product roadmap. A user invokes it as a slash command followed by a description of the update they want:

```
/roadmap-update $ARGUMENTS
```

Its front matter gives the argument hint `<update description>`. The plugin that contains it is designed primarily for Cowork, Anthropic's agentic desktop application, and it also works in Claude Code.